Last month, an engineering lead named Priya settled with her team that a certain module must never call the database directly. She wants that rule to be available later, when someone else picks up work on the module.

The Graphify plugin for Claude provides repository memory for this. A user can explicitly save a note for future work, and can recall decisions and constraints that were saved earlier. The plugin's tool list includes `remember`, `recall` and `memories_about`.

Two conditions affect what Priya will see. A saved note may require workspace review before normal recall returns it, so her rule might not come back right after she saves it. Memory features also depend on the workspace plan, which means that what her team can use is tied to the plan of its Graphify workspace.